Using the Atlassian MCP plugin with Claude Code starts with connecting an Atlassian Cloud account. After that, the user writes natural language prompts. The Claude marketplace listing suggests trying "Create Jira tasks from these meeting notes", "Generate a weekly status report for the Engineering project and publish to Confluence", "Search our Confluence for documentation about the authentication system" or "Convert this spec document into a backlog with an Epic and child tickets".